A marketing agency's cleanup script clears out old campaign projects using a generic HTTP library that resends on any 5xx. One delete has looped all afternoon with the same answer.

The response is a Claude Compliance API 503 whose `error.details.error_code` is `deletion_not_run`. It comes from the project and file deletes for the new projects experience and means that the request deleted nothing. Whether to resend depends on the `x-should-retry` response header, which the script needs to read:

- With `true`, retry using exponential backoff, starting at 1 second and doubling up to 60 seconds. The condition can last for a while.
- With `false`, stop, because another attempt gets the same response.

An earlier call might have deleted the project already, so check that first. If the content still has to go, contact your Anthropic representative and supply the `request-id` response header.